**I registered an external encryption key. Is my workspace attached to it now?**

*The create call in the Anthropic Python SDK succeeded, so I figured that was it.*

Registration is the first of three steps. A customer-managed encryption key (CMEK) is called an external key in the Admin API, and you register it, validate it, then attach it to a workspace:

```python
key = client.beta.organization.external_keys.create(
    display_name="prod-key", geo="us",
    provider_config={"type": "aws", "kms_arn": "arn:aws:kms:..."},
)
client.beta.organization.external_keys.validate(key.id)
client.beta.organization.workspaces.update("wrkspc_...", external_key_id=key.id)
```

The attachment happens on the workspace, through `external_key_id` in the workspace update call. Claude Platform on AWS is an exception: the client differs there, and no validate step exists. These methods are in SDK releases from August 26, 2026 on.